A solo general counsel at a logistics startup has just installed Anthropic's Corporate Counsel Plugin from the claude-for-legal repository. She wants to know what to do first, and whether her answers will be lost when a new version arrives.

Her first run is this command:

```
/corporate-legal:cold-start-interview
```

It walks her through choosing modules, the plugin's practice areas, and then holds a short targeted interview for each area she activates. The result is a modular practice profile, containing only the sections relevant to her, written to this path:

```
~/.claude/plugins/config/claude-for-legal/corporate-legal/CLAUDE.md
```

Her configuration is stored at that location and survives plugin updates, so installing a newer version of `corporate-legal` does not erase what she told it during setup.